**Reaching a restarted Claude Code session by name**

To get back to a Claude Code background session after its process was stopped and restarted, you can run `claude --resume <name>` with the name you gave it earlier. You don't need to name the session again, because Claude Code retains the name when the supervisor, the process that hosts background sessions, performs the restart. The names preserved this way are the ones you assign with the `/rename` command or the `Ctrl+R` shortcut.